While clearing out her late mother's flat, a retired bus driver found a shoebox of family prints. One wedding picture had a tear across the corner, another was creased down the middle, and the color shots had faded. She put copies into her MegaScenes library and wondered whether they could be repaired without her relatives turning into strangers.

Photo Restoration, a plugin listed in the Claude marketplace, is meant for this job. It works on old or damaged photos from a person's MegaScenes library. According to its listing, it repairs scratches, tears, creases, stains and faded colors, and the result is "the same photo with the same people." That last phrase speaks to her worry about the faces, though it is the listing's own claim. To get the plugin, she would use the Add to Claude link on its marketplace page.